**How does the Go SDK pick up metadata from my own reader type?**

*I have a struct that implements `Read`, and I want to use it for Claude file uploads. Where would a name and MIME type come from?*

Multipart file upload parameters in the Anthropic Go SDK are typed `io.Reader`, so your struct qualifies. The SDK sends its contents as a multipart form part and looks at the reader's methods for the rest:

- **File name:** taken from a `Filename()` or `Name()` method. With neither, the name is empty.
- **Content type:** taken from a `ContentType()` method. Without it, the part is sent as `application/octet-stream`.

A type with only `Read` therefore uploads unnamed, with that default content type. Either add those methods or wrap the reader with `anthropic.File(reader, fileName, contentType)`, which sets both values.